A solo developer behind a tide-and-surf forecast app keeps hearing about capabilities that other people are already trying on Claude. His own requests use only the ordinary API, and he asks how anyone reaches something that has not yet become a regular part of it.

On Claude Platform, the mechanism is the beta header. Beta headers let you access experimental features and new model capabilities before they become part of the standard API. A beta feature that needs one states the value it requires, and requests for that feature carry the value.

Suppose he wants an agent to run scripts over buoy readings in a hosted container. That is a cloud sandbox in Claude Managed Agents, which is in beta on every model. Its required beta header is `managed-agents-2026-04-01`, and that value is how his app reaches the feature during the beta.